The tail in keep-tail compaction, a beta feature of the Claude API, is the group of recent turns left out of the summary and resent word for word. These turns return to Claude at full length, with no shortening. Only the older, summarized part of the conversation gets smaller. Each extra turn added to the tail therefore reduces the context room that the compaction frees, and a tail covering most of the history recovers little.